A volunteer helping with an amateur astronomy club's question-and-answer bot exports long member chats and replays them under her own, unrelated account to try out follow-up questions. The bot runs on Claude Fable 5.2, and in her replays it seems to have lost the line of thought behind its earlier answers.

That reasoning travels in `thinking` blocks, the parts of a Messages API response that hold the model's thinking and that the app sends back on later turns. When a stored conversation is replayed, the Claude API drops any Claude Fable 5.2 thinking blocks that another account produced. The club's account created these chats, so her requests lose them.

To keep the blocks, she sends each conversation through the account that produced it. An account linked to that one works too.